A district curriculum coordinator reads a stack of third-grade science writing and finds that the big connecting ideas are hinted at in the activities, yet no child ever says or writes them. The science reference of Anthropic's `k12-lesson-plan-creation` skill treats this as a gap. One of its non-negotiables for grades 3–5 is that crosscutting concepts (CCCs), such as cause and effect, must be named explicitly by students and not just implied. The method has two parts. Teachers should post the relevant CCC, and they should require students to use it in both discussion and writing. The lesson structure supports this during the Sensemaking Discussion, where the teacher pushes toward the CCC by asking what a data pattern tells the class about cause and effect.